**`Ambiguous ←, press again to detach` on Windows (Claude Code v2.1.218)**

`Ambiguous ←, press again to detach` is a Windows message introduced in Claude Code v2.1.218. Attaching means entering a background session's full conversation, as from agent view, the research-preview screen opened with `claude agents`, and `←` detaches from it. On Windows, a `←` pressed within about half a second of attaching showed this message, and Claude Code detached on the second press rather than the first.